What a user asks for, or simply mentions, can be written down as the condition for selecting an Agent Skill. Help with reviewing staged changes is such a request, covered by a Git Commit Helper Skill: `Generate descriptive commit messages by analyzing git diffs. Use when the user asks for help writing commit messages or reviewing staged changes.` A mention of forms is covered by the ending of a PDF Processing Skill's text: `Use when working with PDF files or when the user mentions PDFs, forms, or document extraction.` In both, the condition sits in the "Use when" clause of the `description` field.